**Q: Token use went up for Claude's work in the built-in browser since late December. Did something change with the screenshots?**

Yes. Claude Desktop v19.56994.1 (December 22, 2026) changed the pictures of pages that Claude takes in the built-in browser, in third-party deployments where the `builtinBrowserEnabled` setting is on. The pictures became larger, so that Claude reads small text better.

The trade-off is cost. Pictures of wide pages use more tokens, and your model provider bills those tokens. If your people have Claude work on wide pages in the built-in browser, this change could account for the increase.